**`org_member_limit_exceeded` (Claude API)**

`org_member_limit_exceeded` is an error code of the Claude API's Organization endpoints, returned with HTTP status 400. It means the organization has reached the member limit that Anthropic set for it. Pending invites count toward that limit, so the total includes invitations that are still pending as well as members. The error's `details` field is an `OrgMemberLimitExceededErrorDetails` object:

```
error_code: "org_member_limit_exceeded"
```